The term "success criteria," applied to a support ticket router built on Claude, means the agreed standards that the router will be judged against. They should be clear and measurable, with benchmarks, thresholds, and goals. Developers do not set them alone: the work is done together with the support team. A criterion might pair a metric with a number, such as a rerouting rate below 10 percent or at least 80 percent accuracy on a test set of edge-case tickets.